Before any code ships, a bakery chain's developer has to file a request with the cloud team listing the AWS resources that an internal recipe-costing assistant will need. The draft lists a storage bucket and an encryption key, each with a question mark beside it.

The assistant's workspace on Claude Platform on AWS will use Enterprise Frontier Safeguards (EFS, in beta), and that settles the first item: EFS needs a bucket that the company owns. The key can stay off the request. It is optional, and a workspace that has no key of its own uses an Anthropic-managed key.

When the resources exist, the developer adds them in the Claude Console, which opens from the AWS Console. On the Data retention page, **Organization** must be selected at the top. The bucket is added there, and so is the key if the company chooses to supply one.